A workspace administrator at a game studio sees many colleagues working with Claude in Slack. When he adds up the per-person Slack figures from his usage report, the total is lower than the organization-wide count.

Those figures come from `claude_tag_metrics` in the Claude API's List User Activity endpoint (`GET /v1/organizations/analytics/users`). In the example response the object contains `active_day_count` and `active_message_count`. It covers Claude Tag activity in Slack only for users who have linked a Claude account. Activity by Slack users who have not linked an account appears only in the `/summaries` Claude Tag counts, so the per-user rows do not add up to those counts, and he should use `/summaries` for a figure that includes them.

On deployments that do not offer Claude Tag reporting, `claude_tag_metrics` is omitted from the response. The endpoint requires a Claude Enterprise plan and a `read:analytics` API key.